While writing a Dockerfile, Carmen reaches two questions: whether she must add a GitHub token so that Claude can comment on pull requests, and what she needs so that Claude can filter the JSON replies.

The image is for runners in a Claude Code self-hosted environment, a public beta on Team and Enterprise plans. The runners use Anthropic-managed git (`--use-anthropic-git-proxy`) and omit the GitHub CLI, so Claude Code v2.1.287 or later can provide its built-in `gh`, which supports only `gh api`.

No token is needed for it. The built-in `gh` sends its REST requests through Anthropic-managed git, which supplies the GitHub credential on Anthropic's side. Filtering does need an addition: she must install `jq` in the image for the `--jq` option to work. Whether a particular session gets the built-in `gh` is Anthropic's per-session decision.